Hannah edits a product handbook and wants to be asked before Claude Code searches her `docs` folder by content or file name. Her first attempt was an ask rule, `Grep(docs/**)`, and no prompt ever appeared.

In Claude Code, a path rule intended for the Grep or Glob search tools has to be written as a `Read` rule, because file permissions are checked against `Read(path)` and `Edit(path)` rules. She replaces `Grep(docs/**)` with this:

```json
{
  "permissions": {
    "ask": ["Read(docs/**)"]
  }
}
```

With this rule in place, Claude Code prompts when Claude calls Grep or Glob on a path that matches `docs/**`. There is a limit Hannah should expect: if Claude searches a working directory above `docs`, such as the project root, and the results include files from `docs`, the ask rule doesn't prompt.